An on-call developer is preparing a runbook for nights when the company's delivery app misbehaves. He wants it to name the exact tools that the agent can call to look at live app data, so a tired colleague knows what is available.

The Expo connector on the Claude marketplace queries errors, metrics, traces, sessions and events with Expo Observe. It lists ten tools for this, all prefixed with `observe_`:

```
observe_errors
observe_error_breakdown
observe_error_occurrences
observe_events
observe_event_names
observe_metrics
observe_metrics_summary
observe_routes
observe_session
observe_span_names
```

The names fall into groups that suit a runbook. Three concern errors: `observe_errors`, `observe_error_breakdown` and `observe_error_occurrences`. Two concern events: `observe_events` and `observe_event_names`. Two concern metrics: `observe_metrics` and `observe_metrics_summary`. The remaining three Expo Observe tools are `observe_routes`, `observe_session` and `observe_span_names`.